**Q: We were reshuffling tenant admins in Claude for Government, and after several adds and removals the next change just didn't go through. The other admins also got emails about it all. Is this a bug?**

Both behaviors match features from Claude for Government release 2026.11.19.1. That release added limits on how often tenant administrators can be added or removed. Past a limit, nothing changes, and the tenant portal's **Admins** page says when to try again, so check the page and repeat the change at that time. The same release added an email that tells a tenant's administrators when one of them adds or removes a tenant administrator, which explains the messages your colleagues received.